`./agents/setup.sh` is the setup script in the claude-quickstarts version of the Linear × Claude Managed Agents example. Together with the `ant` CLI, it creates the agent and the environment, which are defined in YAML files matching `agents/linear-assistant/*.yaml`. In Claude Managed Agents, Anthropic's hosted agent runtime, an agent and a sandboxed environment are defined once and then run in sessions.

```
./agents/setup.sh
```

The command from the old claude-cookbooks version, `bun run setup`, is gone.